**How each security control gets a Match, Expected, or Look into verdict**

One of three verdicts (Match, Expected, or Look into) goes to every comparable control, from exactly one decision-table row. The inputs are the control's newest stored attestation activity by `created_at`, or none, and its entry in the Security posture endpoint's response, after items that cannot be compared are set aside. The endpoint is called once for each `uuid` that List organizations returns. This procedure is the Compliance API's daily Security posture check, and it waits for the daily Activity Feed re-read to finish so that late activities are included.